Sending no API key normally earns a 404 from most Claude Compliance API endpoints, yet one request works without a key so long as it presents an access token. It fails with a 401 under three conditions: the token is invalid, the token has expired, or the token was revoked. The request in question is the read of a flagged message on the Safety Cases API.